**Why a `curl | bash` or `--insecure` command doesn't run in Claude Code**

Suppose Claude tries to fetch a script and pipe it straight into a shell with `curl | bash`, adds `--insecure` or a similar flag that switches off a safety guard, or sends sensitive data to an external endpoint. If the Claude Code session refuses these actions while other work proceeds without prompts, the cause is likely auto mode. In that permission mode a classifier model checks actions instead of asking you, and all three behaviors are on its default block list.